**Reference card: turning Claude citations into on-screen footnotes**

This card is for developers who display answers produced with the Claude API citations feature, using any active model such as `claude-opus-5-6`.

**Walk through every text block.** A cited response might be spread over multiple text blocks. Each block can pair one of Claude's claims with a list of supporting citations, so render the block's text and then place a footnote marker for each citation in its list.

**Find the document.** Every citation carries a document index. It is 0-indexed against the list of all documents in the original request, so keep that list in the order it was sent. Index 1 means the second document.

**Interpret the location by document type.**

| Cited document | Location given | First value |
|---|---|---|
| PDF | Page number range | 1 |
| Plain text | Character index range | 0 |
| Custom content | Content block index range into the content list you provided | 0 |

A custom content document is one whose content blocks the developer defines. End values are exclusive in all three cases. A PDF range from page 3 to page 4 therefore covers page 3 only, and a block range from 0 to 2 covers the first two blocks.

**Rely on the pointers.** The API parses citations into these structured formats and extracts the quoted passage, `cited_text`, directly from the document. Citations are therefore guaranteed to hold valid pointers to the provided documents, which makes them more reliable than sources obtained by prompting Claude to cite.